**Q: I'm new to the Zoom Video SDK. My understanding is that the "command channel" carries my app's own data between people, but only inside one session. Have I got that right?**

Yes, on both counts. The Zoom Video SDK command channel enables custom data exchange between participants within the same session. It is session-scoped, so it does not span different sessions.

The Web example in the Zoom plugin of Anthropic's knowledge-work-plugins repository lists four use cases: application-specific signaling, session transfer or waiting room coordination, real-time collaboration data, and custom control messages. Even when the purpose is coordinating a session transfer, the command itself travels only among participants of the session in which it was sent.